**Auditing a PHP codebase by text search before adopting Claude API version `2026-10-21`**

Five searches locate most message code that needs attention in the Claude PHP SDK, where user, assistant, and system messages now have separate classes in `Anthropic\Messages` (beta: `Anthropic\Beta\Messages`).

1. **Search for `MessageParam::with(`.** Skip hits that use named arguments. For positional hits on `MessageParam` or `BetaMessageParam`, `role` now comes before `content`, and the return value is the role's class. The former order throws `UnhandledMatchError`, which PHPStan does not flag, or a `TypeError` if `content` is a list or `role` is an enum case. Swap the arguments or use the role class:

   ```php
   MessageParam::with('user', 'Hello, Claude');
   UserMessageParam::with('Hello, Claude');
   ```

2. **Search for `MessageParam::fromArray` and `new MessageParam`.** `fromArray()` on the union name and `(new MessageParam())->withContent()` both end in "Call to undefined method". Move each to a role class, which supplies `role` on its own.

3. **Search for `Role::`.** Location decides the severity. Inside `withRole()` a case is a `TypeError`, as only the string is accepted. As the `'role'` of an array it still runs but draws a PHPStan report, so write the string. A message that needs a different role should be built as that role's class.

4. **Search for `clearAt`, `outputConfig`, and `ClearAt`.** These beta fields live on `BetaSystemMessageParam` and nowhere else, and `BetaMessageParam::with()` drops them for the other two roles. Import `BetaSystemMessageParam\ClearAt` in place of `BetaMessageParam\ClearAt`.

5. **Search for `MessageParam\Content` and `ContentShape`.** The class is now `MessageContentParam` (beta: `BetaMessageContentParam`), and the PHPStan type is `MessageContentParamShape`. Ruby SDK v2 uses the same two new class names.